Holding the signing key for workload authorization grants (beta) is enough to sign as any agent. In self-hosted Claude Managed Agents, a grant is a short-lived JWT that identifies an agent and is traded for an OAuth access token, and the key holder can produce one for whichever agent they choose. If the key leaks, it remains usable until all authorization servers have dropped it.